**Questions and answers: similar-sounding APIs in Zoom's classic OAuth scopes**

Some Zoom APIs have nearly the same name but belong to different classic OAuth scopes, the named permissions an app requests. These answers rely on the classic scopes reference in the Zoom plugin for Claude, in anthropics/knowledge-work-plugins.

*Is a user's virtual background handled by the same scope as a webinar's?*
They are separate calls. `user:write` lists Upload Virtual Background files and Delete Virtual Background files, along with uploading and deleting a profile picture. `webinar:master` lists the upload and deletion of a webinar's branding virtual backgrounds and the call that sets the default one. Its branding coverage extends to session branding, name tags and wallpaper.

*Where do the token calls appear?*
Get webinar's token is among the `webinar:master` APIs. Get the user's ZAK is the sole API of `user_zak:read`, a scope described as "View user's zak token".

*Are assistants and schedulers webinar features?*
They are listed with the user scopes. `user:write` includes Add assistants, Delete a user assistant, Delete user assistants, Delete a scheduler and Delete user schedulers.

*Whose webinars does `webinar:master` address, and what can it do with them?*
Its description reads "View and manage sub account's user webinars". It creates, gets, lists, updates and deletes webinars and updates their status. Templates can be created and listed, invite links created, tracking sources retrieved and past webinar instances listed.

*Do polls and surveys get equal operations under `webinar:master`?*
No. Polls can be created, fetched, listed, updated and deleted, but surveys have get, update and delete only. For live streams, the scope lists Get live stream details, Update a live stream and Update live stream status.